**We define about 30 tools. What savings range is realistic?**

*Just want a ballpark for programmatic tool calling before I prototype.*

Thirty tools puts you in a band with a known range. Across production Claude API traffic, requests with 10 to 49 tool definitions in their `tools` array typically save 20 to 40 percent of tokens once programmatic tool calling is enabled. That feature lets Claude call your tools from code it runs in a code execution container, and it needs tool version `code_execution_20260120` or later.

Treat the range as typical, not guaranteed, since real savings vary with workload shape. Thirty tools used for parallel lookups with large results differ from thirty tools called one at a time. Compare billed input tokens with and without `allowed_callers` on a representative sample of your traffic to get your own number.